`allowed_callers` explains why a `code_execution_tool_result` block, which carries code execution output, can turn up in a Claude API response. The block becomes possible when another tool in the request lists code execution in its `allowed_callers`. The server-side web search tool does this by default in `web_search_20260209` and later versions. One variation affects parsing: an `encrypted_code_execution_result` inside the block provides `encrypted_stdout` in place of `stdout`, so a response handler has to allow for either field name.